Claude Code can refuse a plugin marketplace in Claude Desktop on 3P even though the managed settings declare it in `extraKnownMarketplaces`. The refusal happens when Claude Desktop has `userPluginMarketplacesEnabled` set to `false`, and also when the Claude Code managed settings already carry a strict list of marketplaces. The fix is to copy the marketplace's `source` object from `extraKnownMarketplaces` into that strict list in the same file, bearing in mind that it then takes the place of the list Claude Desktop supplies. Its key is `strictKnownMarketplaces`.